A member working in Cowork may be told to update Claude Desktop by a message whose wording mentions Code. The message applies to Cowork as well, and it shows up when the installed version is below the minimum that Anthropic accepts for Claude Enterprise organizations with the HIPAA configuration. With automatic updates turned on, the member gets an **Update now** button. This message is the **Update required** dialog.